**What does "invoiced billing" mean for a Linked billing app on Claude Platform? We get a bill from Anthropic, but I'm not sure that's the same thing.**

It probably is. In Linked billing, part of the Claude Platform OAuth beta, customers link their own organizations to your app so that requests can be billed to them. Invoiced billing is about your organization, the one that builds the app. You have invoiced billing if Anthropic invoices your organization for its API usage and your organization doesn't buy prepaid credits.

The distinction matters when you publish. An app from an organization with invoiced billing skips Anthropic's review and goes live as soon as it's published. If your organization buys prepaid credits, the standard route of domain proof and review applies.